Before porting a construction firm's internal materials-tracking agent, built on Claude Managed Agents, a developer asks what the target workspace must look like, given that Anthropic's staff don't review flagged content there.

With Anthropic Human Review off, Claude Managed Agents runs sessions only when all three of these hold:

1. The firm uses Claude Platform directly, not through a cloud provider.
2. The workspace uses Enterprise Frontier Safeguards (EFS), the own-storage and own-review option, for the firm itself and not to offer it to customers.
3. No user profile is attached to the workspace.

A workspace that merely turned review off on Anthropic-managed storage fails the second condition. Passing all three still leaves a gap: dreams don't run in any workspace with Anthropic Human Review off. If the agent needs dreams, it belongs in a workspace with review on.